Being off the Claude API, having HIPAA readiness, or lacking the **Customer use** setting in the Verification Portal each excludes an organization from a particular role. The role exists when a Claude Platform vendor's customers apply to Anthropic for zero data retention (ZDR), and it usually falls to the organization already serving those customers. A vendor with nothing that fits should contact its account team, since it needs an organization that creates user profiles and enrollment links.